**`OTEL_*` environment variables and Claude Code subprocesses**

`OTEL_*` environment variables, which configure OpenTelemetry, stopped being inherited by Claude Code's subprocesses in version 2.1.128 (May 4, 2026). The change covered Bash, hook, MCP and LSP subprocesses. As a result, OTEL-instrumented apps run via the Bash tool no longer picked up the OTLP endpoint that belonged to the Claude Code CLI itself.